The `daily-production-report` skill, part of Anthropic's Claude for Manufacturing plugin, builds a plant's morning production report, including week-over-week movers that compare against earlier production days. Its history comes from one of two places and never from a prior report page. Inside Chain 3, the overnight run that produces the report before anyone asks for it, the `morning-plant-pulse` skill hands over the stored day records. Run alone, the skill compares only against earlier days covered by the exports in front of it, and it says that this is the basis.